To scope a Workload Identity Federation token to an organization's Default Workspace on Claude Platform, supply that workspace's `wrkspc_...` ID, exactly as for any other workspace. The ID belongs in `workspace_id` when calling `POST /v1/oauth/token` directly, and in `ANTHROPIC_WORKSPACE_ID` when the Anthropic SDK builds the exchange from the environment. Both places also take a shorthand that reaches the Default Workspace and still works, though it is deprecated. That shorthand is the literal string `default`.